**Why ask for XML tags in a legal summary?**

*Anthropic's sublease prompt for Claude Opus 5.6 wraps sections in things like `<parties involved>`. Isn't that just decoration? Plain bullets read fine to me.*

The tags are there for your code. When the prompt has Claude place each section of the summary within its own tags, a post-processing step can parse every section out separately. The prompt shows the shape it wants:

```
<parties involved>
- Sublessor: [Name]
// Add more details as needed
</parties involved>
```

With output in this form, you can pull the parties section apart from the others. The result is a structured summary that you can adapt to your use case, and every summary you generate follows the same pattern.